Climbing-gym managers run a membership-reconciliation agent in two deployments. One can insert a short-lived instruction mid-conversation, the other can't, and managers on both want to hear from Claude during long jobs.

The short-lived instruction is a turn-scoped system message: an entry in `messages` with `"role": "system"` and `"clear_at": "next_user_message"`, which lasts until the next user message and is in beta under `mid-conversation-system-clear-at-2026-08-21`. Where that feature is available, the application can count steps that show the user nothing and send a reminder after several of them.

Where turn-scoped system messages aren't available, Claude Platform's fallback is the system prompt. Write the request for regular updates there. For the gym's second deployment, the developer adds a line to the system prompt asking Claude to keep the manager updated regularly during long turns.